A podcast network tags each episode by topic with a Claude API call. Its current prompt gets 96% on the team's test set, and a product manager has booked two weeks of repeated prompt revisions, expecting a visible quality gain.

Before starting this hillclimb (rounds of changing a prompt or configuration and keeping what scores better), the team should check difficulty headroom by looking at the spread of existing results. Once the baseline scores about 95% or higher, the eval cannot discriminate between systems at the top. A hillclimb on it will mostly move cost or latency rather than quality.

Cheaper or faster tagging can still be worth having. The engineer should say so in advance, telling the manager that at a 96% baseline these rounds are likely to change spend and speed, and that this test set leaves little room to show better tags.